An operations analyst, Kwame, uses a repository whose `.mcp.json` server has a helper configured for its request headers. In a `claude -p` run on a new machine, the server connects but the helper never executes, and stderr has a line reading `headersHelper not run`.

Claude Code doesn't run a `headersHelper` on a `.mcp.json` server while the folder is untrusted. It connects the server with its static `headers` alone. In a `claude -p` or SDK session, it prints one `headersHelper not run` line per server to stderr. In an interactive terminal session where only a parent folder was trusted, the trust dialog appears again, and the helper runs once you accept it.

Kwame's run has no dialog, so he trusts the repository by hand. The stderr line shows the exact key, of the form `projects["<path>"].hasTrustDialogAccepted`, which he sets to `true` in `~/.claude.json`.